`experimental-claude-tag-2026-10-21` is the beta header value of the Claude Tag API, the Claude Platform API whose requests include adding, reading, updating and deleting a Bundle's credentials. The API has beta status. Access depends on the kind of organization as well: the Claude Tag API is offered to Claude Enterprise organizations only, so an organization of any other kind can't use it.